Seven tool names appear on one scam-detection listing in the Claude marketplace. Two begin with the prefix `cybersafety_`, namely `cybersafety_scam_check` and `cybersafety_threat_advisor`. A third is `product_kb_support`, and the remaining four are single words: `message`, `email`, `troubleshooting`, and `recommendations`. The plugin that lists these tools is Norton, which is presented under the tagline "Verify scams from web & email".